**Where OAuth questions go in the MCP community**

Questions about OAuth flows, scopes, client registration or token handling in the Model Context Protocol (MCP) count as authorization protocol mechanics, which are the territory of the Authorization Interest Group (Authorization IG). Identity and access control for sensitive financial data lie where that group's work meets a neighbor's. The neighbor is the Financial Services Interest Group (FSIG), whose charter excludes the mechanics themselves.